**Which browser Claude drives on desktop**

When a Claude Cowork task on desktop needs a browser, two options exist. If your preferred browser is your own Chrome, Claude works in it by way of Claude in Chrome. Otherwise, Claude falls to the default, a browser that is built into the Claude Desktop app. Both options are forms of Cowork's browser use, which needs the desktop app open on your computer, including when the session runs in the cloud.